**`projects.tags.update` handles setting, changing and removing**

`client.beta.organization.apps.projects.tags.update` is the single Python SDK call for setting, changing and removing the project tags (cost labels) on a claude.ai project. It belongs to the beta Admin API for Claude Enterprise. The first argument is the project ID, and `tags` maps each tag key's name to a value. Use the name, such as `cost_code`, not the `tkey_` ID. Any tag left out of the map keeps its value.

```python
client = anthropic.Anthropic()

project_tags = client.beta.organization.apps.projects.tags.update(
    "claude_proj_01KGp4eZNug9ri4kE35RSppq",
    tags={"cost_code": "CC-4410", "team": "research"},
)
```